Tracking a Zoom Virtual Agent conversation and then closing it are separate jobs in the lifecycle laid out by the `build-zoom-virtual-agent` skill, part of the partner-built Zoom plugin for Claude in Anthropic's anthropics/knowledge-work-plugins repository. An integration handles the conversation lifecycle together with its UI state through these two names:

```
engagement_started
engagement_ended
```

To finish, the integration ends the chat and then cleans up its listeners, and the name given for ending the chat is `endChat`.